Buying credits or upgrading in a browser by yourself won't prompt Claude Code (v2.1.234 or later) to recheck usage while it waits for a claude.ai usage limit to reset. And with `opusplan`, or any model setting that runs plan mode on a different model, it holds until the reset. Otherwise, three actions inside Claude Code trigger a check and resume the task immediately when usage is available again: switching models with `/model`, signing back in after `/upgrade`, and completing the addition of usage credits through `/usage-credits`.